Step Planner is a Claude-powered component of the AI agent system built by Triple Whale, a North American ecommerce company. It determines the optimal analytical strategy for each business question, so that analyses follow the appropriate approach. Anthropic's case study lists it alongside three other components of the system: the Agent Library, the Deep Dive Agent Swarm and MOI Chat.